**I'm the Owner of our company's Claude Team workspace and the billing staff keep asking for Medicare coverage lookups. How do I add the CMS Coverage connector for the team?**

Organization Owners on Team and Enterprise plans add it from the admin area in four steps:

1. Go to Admin settings > Connectors.
2. Click "Browse connectors".
3. Click "CMS Coverage".
4. Click "Add to your team".

The connector gives Claude access to the CMS Medicare Coverage Database for Part B policies and billing articles. Tell your staff that it excludes Part A inpatient hospital coverage and Part D drug formularies. Also note that returned data may fall under third-party license agreements, which you agree to follow by connecting.